# Running the Claude Office Add-in Against Your Own Cloud

The Claude Office add-in can be configured to call an organization's own cloud instead of Anthropic's API. Anthropic publishes admin tooling for this as a plugin named `claude-for-msft-365-install`, kept in its GitHub repository anthropics/financial-services. An administrator adds the marketplace and then installs the plugin:

```bash
claude plugin marketplace add anthropics/financial-services
claude plugin install claude-for-msft-365-install@claude-for-financial-services
```

The plugin's setup wizard is the command `/claude-for-msft-365-install:setup`. It directs Claude to guide an enterprise admin through provisioning Vertex AI, Bedrock, Azure AI Foundry or an LLM gateway, obtaining admin consent, and generating one or more manifests. The result is a customized `manifest.xml`, which the admin deploys through the M365 Admin Center.

The wizard's first setup question is the one it describes as "the thing admins get wrong": does the organization already run an LLM gateway, such as LiteLLM, Portkey or Kong? If so, the right path is `gateway`, and that holds even when the gateway forwards requests to Vertex or Bedrock. The add-in communicates with the gateway, not with Google or AWS. An organization without a gateway picks `vertex` or `bedrock` depending on where its infrastructure lives, and the add-in then authenticates directly to that provider.

A second question concerns which Office apps are being deployed: Excel, Word and PowerPoint, Outlook, or both. Outlook has its own manifest and additional prerequisites. One of them is the model. On a third-party platform, Claude for Outlook supports only Claude Opus 4.7 and later and Claude Sonnet 5 and later. If only older models are enabled, the add-in connects and then fails on every message.